**Hello! Trying to understand permissions. When I attach an uploaded file to a session, does the Claude agent get write access to it?**

It gets read access only. In Claude Managed Agents (beta), mounting means placing an uploaded file into the session's sandbox, and what arrives there is a read-only copy. The agent can open and process it, but the file you originally uploaded stays as it was, since the agent has no way to modify it.

When a task calls for a changed version, such as a reformatted config or a filtered table, the agent writes that version to a new path in the sandbox. The mounted copy has its own `file_id` for that session and doesn't count against your storage limits.